**Mailbag: "I was asked to promote someone. Which role do I change?"**

*A reader writes:* My manager wants Priya promoted in our Claude organization, and I plan to script it in Python with the Admin API. I see two update methods. Which is right?

*Reply:* Ask your manager where the promotion applies, because the Admin API treats an organization role and a workspace role as different things.

If Priya needs a new role across the organization, look up her `user_...` ID first. Items from `client.organization.users.list` show `id`, `email` and `role`. Then pass the ID and the new role to `users.update`, which returns the user with `id` and `role`.

If she is to run one workspace, change her role inside it with `workspaces.members.update`. Watch the argument order there: the user ID leads and the workspace is a keyword, whereas `add` and `list` on workspace members start with the workspace ID.

```python
import anthropic

client = anthropic.Anthropic()

# Organization role
user = client.organization.users.update(
    "user_01WxYzAbCdEfGhJkMnPqRsTu", role="developer"
)

# Role within one workspace
member = client.organization.workspaces.members.update(
    "user_01WxYzAbCdEfGhJkMnPqRsTu",
    workspace_id="wrkspc_01JwQvzr7rXLA5AGx3HKfFUJ",
    workspace_role="workspace_admin",
)
```

You did not say which kind of organization you have, and it matters. In a Claude Console organization, both updates send an access token, so export one as `ANTHROPIC_AUTH_TOKEN` and run `unset ANTHROPIC_API_KEY` beforehand. A key left in that variable wins over the token in both the SDK and the `ant` CLI. In a Claude Enterprise organization, set this code aside and follow the User management samples, which are the ones to use there for inviting people and for adding, changing or removing members.